How much should a software startup set aside at month end for wages, the sales team's annual incentive and unused vacation? Jamal, its first finance hire, knows which accounts to use but not how to size the amounts. The journal-entry-prep skill in Anthropic's finance plugin gives four considerations for payroll accruals. The salary accrual is calculated from working days in the period versus the pay period. Bonus accruals should reflect the plan terms, namely target amounts, performance metrics and payout timing, so Jamal needs the sales plan document in front of him. Employer-side taxes and benefits belong in the accrual as well, and the skill names FICA, FUTA, health and 401k match. PTO/vacation accrual liability is tracked if policy or jurisdiction requires it, which means Jamal must check both before deciding. The skill itself does not provide financial advice.